"How will it know the folder exists?" asks a developer at a catering company. Her event-quoting agent runs on Claude Managed Agents, and she has saved venue quirks and past menus for it to reuse between sessions. She has drafted a paragraph of prompt text that spells out where those notes live, and she expects to rewrite it whenever the setup changes.

Memory stores (beta) handle the pointer for her. A memory store is a collection of text documents that is mounted as a directory in the session's sandbox when attached. For each mount, a descriptive note is added to the system prompt automatically, telling the agent where to look. Attaching a venues store and a menus store therefore describes both mounts.

The agent still needs the agent toolset enabled at creation to read those files. On Amazon Bedrock, stores are reached through service-run memory tools, not a mounted directory.